**The "decision point documentation" pattern**

Decision point documentation is a pattern from the plugin-dev plugin's command-development skill. It marks a pause in a Claude Code slash command with an HTML comment and explains why the command cannot proceed automatically; in the example, the reason is that deployment is risky. That example displays the target, current version and new version, then awaits input before the remaining automated steps.

```markdown
<!-- DECISION POINT: User confirms configuration -->
<!-- This pause allows user to verify everything is correct -->
<!-- We can't automatically proceed because deployment is risky -->

Review the above configuration.

**Continue with deployment?**
- Reply "yes" to proceed
- Reply "no" to cancel
- Reply "edit" to modify configuration

[Await user input before continuing...]
```